**Q: How do I stop Claude Code from asking me about the same website every time it fetches a page?**

Approve the domain ahead of time for WebFetch, Claude Code's tool for looking things up on web pages. There are two ways. You can select **Yes, and don't ask again for `<domain>`** when a permission prompt offers it, or you can add an allow rule to a settings file:

```json
{
  "permissions": {
    "allow": ["WebFetch(domain:example.com)"]
  }
}
```

To confirm the rule, run `/permissions` in a session. The dialog lists the rule, and selecting it shows which settings it comes from. If your organization sets `allowManagedPermissionRulesOnly`, a rule in your own settings file is ignored for `WebFetch` calls, and an administrator has to add it to managed settings.